Costs kept climbing at a two-person interior design startup after the monthly cap should have kicked in. They had never split their Claude API account into sections, and the week had included prompt tinkering in the browser, a few long agent runs, and some terminal coding help.

Their cap was a spend limit on the default workspace, the workspace every organization has. Such a limit might not count or stop some usage in that workspace:

- Claude Console usage, such as playground
- Claude Managed Agents sessions
- Claude Code or Claude Desktop usage, when a member signs in with a Claude Console account and uses the default workspace

The organization's spend limit does apply to all of this usage. To bound the total bill for those activities, the pair should rely on the organization-level limit instead of the default workspace's.